The dcf-model skill's troubleshooting guide in anthropics/financial-services gives four checks for a discounted cash flow (DCF) model whose implied share price is far too high. First, check that terminal value is not more than 80% of enterprise value (EV). Second, verify that terminal growth is less than WACC, the weighted average cost of capital. The guide then says to review whether the growth assumptions are realistic and to consider whether margins are too optimistic.